# Picking up a turn that stopped early (Go message threads)

When a turn on an Anthropic Go SDK message thread (a beta feature that holds the conversation on the server) ends early, it can be continued by hand. For a tool loop that halted at that point, build a fresh runner with `thread.NewToolRunner(tools)`. Outside a runner, call `thread.Send` with no messages:

```go
msg, err := thread.Send(ctx, anthropic.BetaMessageThreadSendParams{})
```

Resuming this way depends on two conditions: the `resumption-2026-10-08` beta and `Resumption` being enabled.